Marisol runs a small ceramics studio and writes her own updates about new glazes and weekend classes. She keeps losing track of which announcements have gone out, which are still waiting, and which ones drew any interest. Hermoso Social Scheduler, a plugin listed in the Claude marketplace, covers those three needs. According to its listing, it lets a person publish and schedule their own posts to their own connected accounts, see what is queued, and see which posts performed.

For Marisol, that means she can schedule Saturday's class announcement ahead of time, check the queue to confirm that it is waiting, and later look at which of her posts did well. The scope is her own material on her own accounts, and those accounts need to be connected.